**Taking all users off the cloud provider**

When no Claude Desktop user should stay on the cloud provider, the policy or profile must lose its provider connection keys, for example those beginning with `inference` or `bootstrap`, together with `deploymentMode`, `deploymentOrganizationUuid`, and `disableDeploymentModeChooser`. Organizations supplied by a bootstrap server copy the keys they still want directly into the policy or profile. These edits make up the key removal for the option that moves everyone to Claude Enterprise.